The Prospect Summary is output A of the prospect-intake skill in Anthropic's Claude for Financial Advisors plugin. It is a plain-English, prospect-facing document in three parts. Accounts in Scope gives the account types or registrations reviewed, with no account numbers and no custodian internals beyond what identifies the account type. Holdings Snapshot is a high-level view of what's held, by account. Total Assets Under Review is the sum across all accounts. It carries no asset mix or allocation commentary, no fees, and no performance or return claims, since it confirms "here's what we received and understood," nothing more.